**New to iPhone here. There's that panel I pull down from the corner of the screen. Can Claude go in there?**

It can. That panel is the Control Center, and Claude for iOS can be added to it on iOS 18 and above. The process is short:

1. Open the Control Center by swiping down from the upper right side of your screen.
2. Tap and hold to add a control.
3. Tap "Add a Control."
4. Scroll until you find "Open Claude" and add it.

From then on, Claude for iOS is accessible from your Control Center.